`break loop;` is the statement that ends the Claude Managed Agents event loop in TypeScript. The loop dispatches with `switch (event.type)` inside `for await`, where a plain `break` leaves only the `switch`. Labeling the outer loop `loop:` gives the code a way to exit it from within a case. The exit fires on a `session.status_idle` event whose stop reason isn't `requires_action`, the reason that means the session is waiting on the client.

```typescript
loop: for await (const event of stream) {
  switch (event.type) {
    case "session.status_idle":
      if (event.stop_reason.type !== "requires_action") {
        break loop;
      }
      break;
  }
}
```